Delegating work doesn't move it outside review in Claude Code's auto mode. A risky-looking task description can be stopped before anything launches, every action during the run meets the parent session's decision order and rules, and the finished work and report are examined ahead of the parent reading them. That last check doesn't apply to agent team teammates. Setting `permissionMode` in the frontmatter changes nothing, since it is ignored. These three classifier checks cover a subagent that Claude starts with the Agent tool.